**We moved our Inference hooks endpoint and left a redirect at the old URL. Is that fine, or will users get denied?**

The redirect breaks the exchange, though it isn't a deny. In Inference hooks for Claude Enterprise organizations, any non-200 status from your AI security server (the HTTPS service returning allow or deny verdicts) is a webhook failure, and redirects are included. Timeouts, unparseable or oversized response bodies, and unreachable endpoints are webhook failures too.

A webhook failure never turns into a deny. Your organization's failure handling setting decides the outcome: the affected request or file is either blocked or proceeds without inspection. Have your administrator configure the new URL directly so the server responds without a redirect.